**I uninstalled every plugin from Claude Code about a month ago, yet old version folders are still in the plugin cache. Shouldn't uninstalling have deleted them?**

Uninstalling doesn't delete the directory right away. On an update or uninstall, Claude Code writes an `.orphaned_at` marker into the previous version directory. A background cleanup removes the directory once that marker is at least 14 days old, skipping any version it sees a session on the same machine still using.

Your folders outlasted the 14 days because the sweep runs only while `installed_plugins.json`, the record of installs, lists at least one install. With your last plugin gone, the orphaned directories remain until you install another plugin.